For a non-lawyer in the US who must find counsel before signing a vendor AI agreement, the suggested first stop is the state bar. In England & Wales it is the SRA or the Bar Standards Board; in Scotland, Northern Ireland, Ireland, Canada or Australia it is the Law Society; elsewhere, the local equivalent. The regulator's referral service is described as the fastest starting point in the message that Claude shows under `/vendor-ai-review`, a skill of the ai-governance-legal plugin in anthropics/claude-for-legal.